**Q: Awkward situation: too few directors showed up and we didn't have quorum. Will the corporate-legal board-minutes skill still draft the minutes for me?**

It will stop first. When quorum was not present, the board-minutes skill in Anthropic's claude-for-legal repository tells Claude to stop and flag the problem before drafting, and it instructs: "Do not produce minutes that imply a valid meeting occurred." The question is to be surfaced to outside counsel. The skill's reason is that the remediation path, whether ratification, re-meeting, written consent or something else, depends on the state of incorporation and on the nature of the action taken.